Displaying Claude's reply in a Go program means picking the text blocks out of the response's content. Once `client.Messages.New` has returned a `message` from the Claude API, range over `message.Content` and print the `Text` field of every block that proves to be an `anthropic.TextBlock`. With the Anthropic Go SDK, that test is a two-value type assertion applied to the result of `block.AsAny()`:

```go
for _, block := range message.Content {
	if textBlock, ok := block.AsAny().(anthropic.TextBlock); ok {
		fmt.Println(textBlock.Text)
	}
}
```